**Auto-update channel** is the entry in Claude Code's `/config` menu that manages the `autoUpdatesChannel` setting, which decides the release channel for updates. Picking stable there writes `"stable"` to `autoUpdatesChannel` in user settings, and switching back to latest removes the key. Running `claude install stable` or `claude install latest` also saves the channel named in the command. Homebrew installs ignore the key.

```bash
claude install stable
claude install latest
```